**Two betas in one Claude SDK call**

Using two experimental Claude API features together from an SDK means naming both on the call. Java chains one method call per feature: `.addBeta("feature1").addBeta("feature2")`. Rust passes both names at once with `.betas(["feature1", "feature2"])`. Go writes `Betas: []anthropic.AnthropicBeta{"feature1", "feature2"}`, and C# writes `Betas = ["feature1", "feature2"]`. PHP has `betas: ['feature1', 'feature2']`, while Ruby and TypeScript share `betas: ["feature1", "feature2"]`. In Python the list goes to the `betas` parameter: `betas=["feature1", "feature2"]`.